**Pre-registrable discipline: the walk's value on low-cost evals**

Pre-registrable discipline means that a search procedure can be written down and committed to before results come in. It is the main thing the staircase walk, a path through Claude model tiers and effort levels, provides when the eval is cheap to run. Dollar savings are modest in that situation, since even an exhaustive sweep costs little. In one measured program, the entire model × effort grid came to about $20 all-in.